Consent-aware CRO (conversion rate optimization) decisions, export limits, cohort mix and funnel evidence are among ten areas of Microsoft Clarity work named in one Claude marketplace listing. The other six are performance and script errors, content and user intent, conversion maps, click and scroll diagnosis, heatmap confidence, and behavioral metric contracts. The listing says these areas are covered by the 17 skills of the Clarity Insights Skills - Automations.app plugin.